**Should I dedupe Claude Code Analytics API results by user? Keeping only the last row per person seems cleanest.**

Don't, because you would drop real usage. Repeated rows for a person aren't duplicates. Each record covers one actor, meaning a user or an API key, and one combination of four values: `terminal_type`, `customer_type`, `subscription_type` and `is_remote`.

Suppose a developer runs Claude Code in `vscode` in the morning and in `tmux` after lunch. Those are two `terminal_type` values, so the day's results hold separate records for that developer. Local and remote sessions split the same way through `is_remote`. To get an actor's daily totals, add up all of that actor's records for the day.